**Comparison: three routes to self-service analytics**

Self-service data analytics means letting coworkers get answers to business questions without filing ad-hoc requests with a data team. Anthropic's article of June 3, 2026, "How Anthropic enables self-service data analytics with Claude," says that enabling it "has traditionally been a slog" and discusses three routes.

| Route | Drawback according to Anthropic |
|---|---|
| Wide, denormalized tables for less technical coworkers | These often produce overlapping views with inconsistent definitions as the business scales, and they do little for employees with little desire to learn SQL. |
| Ringfenced environments for users | These often miss the long tail of business questions and lead to metric and dashboard bloat as teams silo their work. |
| LLM agents pointed at a warehouse and left to execute | This setup can create a false sense of precision. |

The authors say the LLM route avoids the difficulties of the first two, but it carries its own risk. Stakeholders lose contact with the underlying infrastructure, documentation and expertise that previously guided them toward carefully curated datasets.

The consumer of the data model also changes. A data expert such as a data scientist is no longer the end user; agents are, and they act on behalf of people with varying degrees of data expertise. The article concludes that results cannot require the user to validate their correctness, because the end user does not know how.

Anthropic reported its own figures for the LLM route: 95% of business analytics queries were automated via Claude, at roughly 95% aggregate accuracy. It said this freed its data scientists from often rote work for more strategic tasks such as forecasting, causal modeling and machine learning.